The `Model` field of `anthropic.BetaAgentNewParams` expects a struct when a Go program creates a Claude Managed Agents agent. The model name sits in that struct's `ID` field, and the struct type is `anthropic.BetaManagedAgentsModelConfigParams`. Assigning `"claude-opus-5-6"` directly to `Model` is not the shape the SDK uses here.

```go
agent, err := client.Beta.Agents.New(ctx, anthropic.BetaAgentNewParams{
    Name:  "Docs Helper",
    Model: anthropic.BetaManagedAgentsModelConfigParams{ID: "claude-opus-5-6"},
})
if err != nil {
    panic(err)
}
fmt.Println(agent.ID)
```